"What's the holding? One sentence." is one of three holding/rule prompts, the others asking for the portable takeaway of the case and for the wording the student would use in their outline. A separate warm-up group concerns the parties, the events, procedural posture, the actions of the trial and appellate courts below, and the reason the casebook includes the case. Both groups are question categories in cold-call-prep, a Law Student plugin skill in Anthropic's GitHub repository anthropics/claude-for-legal.